# Troubleshooting: empty fields in Claude Code compliance activities

**Symptom:** Records returned by the Claude Compliance API endpoint `GET /v1/compliance/activities` have fields that are empty, null or missing. Some of these gaps carry meaning, and others come from fields that were withdrawn.

**`keys_written`, `keys_deleted` or `repo` never has a value on `claude_code_team_memory_updated`.** This activity reports an update to Claude Code team memory shared with the organization. All three fields are withdrawn and never populated. Read `keys_written_count` for the number of entries created or updated, and `keys_deleted_count` for the number removed.

**`guide_name` is blank on `claude_code_team_onboarding_guide_updated`.** That field is withdrawn too and is never filled in. Identify the Claude Code team onboarding guide by `guide_short_code`, a required field holding the public URL handle that appears in the share link. The guide's tagged ID may also be present in the optional `guide_id`.

**`previous_access_level` is missing on `claude_code_team_memory_acl_updated`.** This activity covers RBAC (role-based access control) groups in the team-memory ACL, its access list. The field is absent when the group wasn't in the list before the change. For a removal, it holds the access level that was removed. Its companion, `access_level`, gives the level granted when `action` is `set`.

**`scan_project_id` is null on `claude_code_security_webhook_created`.** A Claude Code Security outbound webhook that is organization-wide has a null here. Otherwise the optional field is the scan project's tagged ID. To identify the webhook itself, rely on the required `webhook_id` (its tagged ID) and `url`.